**Where the token for a timed-out turn is found**

Picking up a turn that the Claude Messages API ended at or before its server timeout requires a resumption token, and not every such response has one. With Resumable Messages (beta) enabled, the response's stop reason is `server_timeout`. The application then reads the `type` inside `stop_details.resumption`. It resumes with the token in that same object when the value is `available`, and it treats all other values as a response without a token.